**I've tuned /start in Claude Cowork to how I like my week prepped. Can my directs and my EA use my version, or does everyone have to rebuild it?**

Share it, and nobody has to rebuild anything. Once you have customized `/start`, the Productivity plugin skill that writes a context-and-agenda brief per meeting, it carries your skip list, your prep tiers and your agenda format. Sharing that version with teammates means your direct reports and your executive assistant produce briefings in the same shape as yours. It also helps with handoffs: anyone covering for you walks into Monday with the same context you would have had.